A multiplayer game studio federates its SPIRE workloads with the Claude API for in-game dialogue tools. The machine chosen to publish signing keys to the internet has no path to SPIRE Server, although a SPIRE Agent runs on it.

The SPIRE OIDC Discovery Provider, which publishes the discovery document and signing keys that Anthropic reads during Workload Identity Federation, has two ways to connect. A `server_api` block attaches it to SPIRE Server's privileged API socket. A `workload_api` block, configured with `socket_path` and `trust_domain`, obtains the bundle through a SPIRE Agent's Workload API instead.

The studio picks `workload_api`, because its provider runs on a node that cannot reach the Server. The same choice applies in a second case: when the discovery provider should not have access to the Server API at all.